The Perspective AI connector stays useful to Claude after a study has launched. During a running study of AI-moderated customer interviews, Claude can check completion and trust scores, pull an individual transcript, search across all of the conversations, and run aggregate analysis. According to the connector's Claude marketplace listing, Claude does this work without exporting anything.